Upgrading to a more recent web search or web fetch tool version breaks requests to Claude if the Microsoft Foundry deployment is hosted on Azure: the call comes back as `400 Bad Request`, by design. There are two ways forward. A workload that wants cache bypass, dynamic filtering or response inclusion should use a deployment hosted on Anthropic, where later versions are available. A workload that stays on Azure hosting has to keep to the basic versions, `web_search_20250305` for search and `web_fetch_20250910` for fetch.